Who signed the agreement matters when reading the eligibility rule. When the other party to a company's Business Associate Agreement (BAA) is Anthropic, that company currently has no way to use Enterprise Frontier Safeguards (EFS) on Amazon Bedrock, where the feature is in beta. A BAA with the cloud provider appears in a separate rule, under which traffic with protected health information (PHI) stays off EFS even when that agreement exists.